**Where a beta header for a model query belongs now**

Beta headers and Models calls still combine on Claude API version `2026-10-21`, but only through the beta namespace. A regular Models call no longer has `betas`, `Betas` (C#, Go), `.addBeta()` (Java) or, for `ant models`, `--beta`. Expect a different SDK result type after the move: `BetaModelInfo` rather than `ModelInfo`. The entry point is `client.beta.models`, spelled `client.Beta.Models` in C# and Go, `client.beta().models()` in Java and `$client->beta->models` in PHP.